**Q: Can I just `helm install` my way to an MCP tunnel for Claude Platform today, or is there a gate?**

There is a gate. MCP tunnels on Claude Platform are in research preview, so you first request access at https://claude.com/form/mcp-tunnels.

Once you have access, the Anthropic Helm chart is how you install the tunnel stack on Kubernetes. It puts the stack into your cluster as a single Deployment and attaches that Deployment to a tunnel. The tunnel can come from either of two places. With programmatic access, the chart's setup hook can create it for you during the install. Alternatively, you create a tunnel in the Claude Console beforehand and attach the chart to that existing one.